A regional logistics company wants a nightly script that configures Claude in its dispatch Slack channels, so that nobody has to click through settings by hand. The platform engineer's first question is whether the company can use an API for this at all, and what the requests need.

The Claude Tag API makes changes to Claude Tag programmatically, including setting up Slack channels and workspaces and attaching Bundles to them. Two conditions apply. First, it is available to Claude Enterprise organizations only, so the logistics company must be one. Second, the API is in beta and has a beta header, whose value is:

```
experimental-claude-tag-2026-10-21
```

The engineer confirms that the organization is on Claude Enterprise and then uses that beta header value for the script's Claude Tag API requests.